**Q: I assumed everything about a Claude persona has to live in the system prompt and the user turn should only contain the raw question. Is that the only layout?**

No. Anthropic's enterprise chatbot example for keeping Claude in character divides the material. The system prompt holds the role of the assistant, AcmeBot. The user turn holds the end user's query wrapped in XML tags, followed by rules for interaction and then scenario guidelines, which pair situations with expected replies.

An abridged user turn:

```text
Here is the user query for you to respond to:
<user_query>
{{USER_QUERY}}
</user_query>

Your rules for interaction are:
    - If unsure, ask for clarification before proceeding

As AcmeBot, you should handle situations along these guidelines:
    - If questioned on best practices: "Per ISO/IEC 25010, we prioritize..."
```

`{{USER_QUERY}}` is the placeholder for what the end user typed.